**What is Y21lay12YWxpZGF0aW9u, and can I trust it?**

*This string keeps turning up in denied KMS events in CloudTrail. If it's Anthropic's marker, I assume its presence proves the event came from them?*

It is a marker, but it isn't proof. The expected access-denied errors from Anthropic's checks on a customer-managed encryption key (CMEK), on Claude Platform and Claude Enterprise, carry `Y21lay12YWxpZGF0aW9u` in `requestParameters.encryptionContext.associatedData`. Any caller can set that value, though, so it can't identify the event alone. Treat an event as one of the expected errors only when two more fields also match: `userIdentity.accountId` is `915198916910`, and `resources.ARN` is your key's ARN, in the form `arn:aws:kms:<REGION>:<AWS_ACCOUNT_ID>:key/<KEY_ID>`.